**Architecture decision record: credentials for jobs that change Claude telemetry destinations**

**Context.** The Claude API exports OpenTelemetry spans to destinations, each of which holds an observability platform's endpoint URL and authentication headers. Our jobs create destinations through the Admin API and replace header credentials on a schedule. We run on the Claude API and on Claude Models on Google Cloud (Anthropic managed).

**Options on the Claude API**

| Credential | Result for destination changes |
| --- | --- |
| Console Admin API key | Always refused |
| Other API keys | Refused by default |
| Admin sign-in to the `ant` CLI | Accepted |
| `org:admin` token for a service account with the admin role | Accepted |

**Decision.** Rotation jobs send the `org:admin` token. A refused API key would leave the old credentials on the destination, and deliveries would start failing once the observability platform revoked them.

**Google Cloud.** Jobs there use Google Cloud credentials. CLI steps don't run `ant auth login`, and they clear CLI credentials such as `--profile` and `ANTHROPIC_API_KEY`. Steps written with cURL use the base URL for organization-level routes, ending in `/claudeOrganization/invoke`.

**If we adopt Claude Platform on AWS.** Requests would be signed with AWS credentials.

**Request contents.** A create request carries the endpoint URL, the headers and `traces.max_content_bytes`, a byte size that the observability platform accepts. Our Go and C# code names that field `Traces.MaxContentBytes`; Java and PHP code would use `traces.maxContentBytes`.

**Consequences.** Remaining tasks use the other methods of the telemetry destinations API, which list, test, change or delete destinations, and add or remove one workspace.